Worse answers on hard problems are a possible side effect of telling Claude to cut back on its reasoning. An application on the Claude API might add such an instruction because thinking adds latency, yet tasks that depend on reasoning can lose quality as a result. The trade-off belongs to adaptive thinking, the mode where Claude chooses its own amount of thinking per request. Comparing answer quality on the same requests, with the instruction and without it, reveals whether the loss occurs.